Turning off both web tools and setting the default permission policy to `auto` takes a single tools entry when an idle Claude Managed Agents (beta) session is updated. Each web tool is listed by name with `"enabled": False`, and the policy goes under `default_config`. Both settings belong to the built-in toolset, whose type is `agent_toolset_20260401`. In this Python call it becomes the session's whole tool list:

```python
client.beta.sessions.update(
    session.id,
    agent={"tools": [{
        "type": "agent_toolset_20260401",
        "default_config": {"permission_policy": {"type": "auto"}},
        "configs": [
            {"name": "web_fetch", "enabled": False},
            {"name": "web_search", "enabled": False},
        ],
    }]},
)
```